Mei has finished registering her university lab's own GitHub server with her Claude organization. The next step is letting the data-pipeline channel work on two repositories stored there, and she wants to know how to point Claude at that server instead of github.com.

In Claude Tag, repositories are granted through a bundle: granting a repository in a bundle makes it available to Claude in any channel where the bundle applies. Once a GitHub Enterprise host has been registered, the dialog for adding a repository to a bundle includes a **GitHub instance** picker. Mei opens that dialog, selects her GitHub Enterprise Server host in the picker, and grants the two repositories. A grant doesn't clone any code, so her colleagues should name the repository in the first message of a code task.